**What is Lawtern in the Claude marketplace, and can I treat what it tells me as legal advice?**

Lawtern is a plugin listed in the Claude marketplace for work with Polish and EU law. Its listing says it provides verified sources of that law in five categories: legislation, case law, decisions, registers and calculators. These sources reach Claude through the Lawtern MCP connector, which connects to mcp.lawtern.com. The word "verified" is the listing's own description.

You should not treat the output as legal advice. The Lawtern listing states in Polish: "Odpowiedzi mają charakter informacyjny i nie stanowią porady prawnej." In English, that means the answers are informational in nature and do not constitute legal advice.